**Which Instant models does `claude-haiku-4-5-20251001` replace?**

Three retired model IDs with "instant" in the name lead to the same recommended replacement, `claude-haiku-4-5-20251001`. They are `claude-instant-1.0`, `claude-instant-1.1` and `claude-instant-1.2`, the Claude Instant models, which Anthropic retired on November 6, 2024. Switching from one Instant version to another does not restore a broken Claude API integration, since none of the three is available. Partner-operated platforms, such as Amazon Bedrock, set retirement schedules of their own, so dates there can differ.